**Shortest Python snippet to stop Claude Tag from calling `uploads.example.com`?**

Create a domain entry on the Bundle with the `block` action, passing the Bundle's `capp_` ID first:

```python
client = anthropic.Anthropic()

domain = client.beta.organization.claude_tag.bundles.domains.create(
    "capp_011CZkZjLP1cWxj5EtMmdgbq",
    match={"hosts": ["uploads.example.com"]},
    action={"type": "block"},
)

print(domain.id)
```

The entry refuses requests to a host that Claude could otherwise reach. The same `create` method with `action={"type": "allow"}` makes an allow entry instead. Don't treat the block as airtight: domain entries don't cover some requests, such as pages opened with Claude's fetch tool. The call belongs to the Claude Tag API, a beta for Claude Enterprise organizations only, and your Enterprise Admin API key needs the `write:claude_tag` scope.